For lively presentations that call for a fresh, organic look built on vibrant colors taken from the garden, Anthropic's theme-factory skill offers a matching theme. It is called Botanical Garden. Its definition lives in the anthropics/skills repository on GitHub, in a Markdown file under the skill's themes folder, at the path `skills/theme-factory/themes/botanical-garden.md`.